`CreateVideoContainer(hParentWnd, rc)` is the call in Custom UI mode of the Zoom Meeting SDK for Windows that makes the SDK create a child HWND (window handle) inside the app's parent window. The app never sees or manages that child directly. The SDK owns the child's WndProc (window procedure), binds a D3D11 swap chain to it, and composites all video onto one surface.